**One grocery planner, several clouds**

A team running a meal-planning app has services on both AWS and Google Cloud. They want to stop maintaining their own agent loop, but first they need to learn where a hosted alternative is offered.

Claude Managed Agents, which replaces a hand-written agent loop with managed infrastructure, is available on four platforms, and it is in beta on all of them:

- Claude API
- Amazon Bedrock
- Claude Platform on AWS
- Claude Models on Google Cloud (Anthropic managed)

Amazon Bedrock and Claude Platform on AWS are separate entries, so the team should be clear about which one it uses. On Amazon Bedrock, parts of the general guidance for migrating to Managed Agents don't apply as written. A team migrating there should read the Bedrock-specific guide, Claude Managed Agents for Amazon Bedrock, first.